An operations director at a logistics company notices that her staff ask Claude about shipments and customers, but the company's knowledge about its data sits in a separate system. Her company keeps that knowledge in Collibra, and she wants to know whether the two can be linked.

Collibra is listed as a plugin in the Claude marketplace, under the tagline "Context and control for AI." The plugin centers on Collibra's MCP server, the component that connects AI assistants to an organization's enterprise data intelligence platform. The listing says that this connection lets users discover data assets, explore lineage, manage data classifications and work with data contracts. To set it up, she opens the Collibra page at claude.com/marketplace/plugins/collibra and selects "Add to Claude," which opens in a new tab.